The 3-statement-model skill, part of the model-builder plugin in Anthropic's anthropics/financial-services repository, sets number formats for the models it builds. Negative values appear in parentheses, not with minus signs. Currency has no decimals for large figures and 2 decimals for per-share figures. Percentages carry 1 decimal place. Headers are set in bold with a bottom border, and directly below them the model includes a units row stating what the numbers are measured in, such as $ millions or %.